Claude for Outlook, the add-in that brings Claude into the Outlook inbox and calendar, carried a warning tied to the September and October 2026 Microsoft 365 updates on Windows. After those updates, some users were missing their chat history and their uploaded skills in the Claude add-in. Anthropic said at the time that it was working with Microsoft to solve the issue.